**Q: My parser expects plain text from Claude's web fetch tool, but a PDF link gave me a string starting with "JVBERi0x". Is it corrupted?**

It is fine. When the Claude API's web fetch tool retrieves a PDF, the document block inside the result carries the file as base64-encoded data. The block's `source` has `type` set to `"base64"` and `media_type` set to `"application/pdf"`:

```json
{
  "type": "document",
  "source": {
    "type": "base64",
    "media_type": "application/pdf",
    "data": "JVBERi0xLjQKJcOkw7zDtsOfCjIgMCBvYmo..."
  },
  "citations": { "enabled": true }
}
```

Compare that with a fetched article, whose source can look like `"type": "text"` with `"media_type": "text/plain"`. Have your parser check `source.type` before reading `data`, and decode the base64 when you need the PDF bytes. The enclosing `web_fetch_result` still includes `url` and `retrieved_at`.